The Meeting SDK bot authentication guide in the Zoom plugin (Anthropic's knowledge-work-plugins repository) lists one required OAuth scope for each of two token types. A ZAK (Zoom Access Key) token, which authenticates a bot as a specific Zoom user, requires `user:read:zak`. An OBF (On-Behalf-Of) token, which ties a bot to a user present in the meeting, requires `user:read:token`. The guide shows the OBF token being requested with an OAuth access token:

```bash
curl -X GET "https://api.zoom.us/v2/users/me/token?type=onbehalf&meeting_id={meeting_id}" \
  -H "Authorization: Bearer {access_token}"
```